**Where Claude Meetings notes were sent, and to whom**

An administrator reading the Claude API compliance feed (`GET /v1/compliance/activities`) can answer three questions about the distribution of notes from the Claude Meetings assistant. Who the notes were addressed to is reported as `owner_only`, `recipients` or `unspecified` in `visibility`. Where they went is reported as `email` or `unspecified` in `destination`. How many people they were sent to is in `recipient_count`, which code must be ready to find missing or null. All three fields belong to the `meeting_notes_distributed` activity.